# How to Set Up Compliance Tracking with the Four Components

The Operations plugin in Anthropic's repository anthropics/knowledge-work-plugins includes a `compliance-tracking` skill that organizes the work into four components: control inventory, audit calendar, evidence management and gap analysis. The steps below follow the order in which the skill lists them. A framework here is a set of compliance requirements such as ISO 27001, a control is a measure taken to meet a requirement, and evidence is the material collected for a control.

**1. Build the control inventory.** Map each control to the framework requirements that it addresses. Document who owns the control and what evidence goes with it, and track how effective the control is.

**2. Fill in the audit calendar.** Three kinds of time information belong here: upcoming audit dates and deadlines, the timelines for collecting evidence, and the deadlines for remediation, meaning the work of fixing what falls short.

**3. Manage the evidence.** For every control, answer three questions. What evidence is needed? Where is it stored? When was it last collected?

**4. Run the gap analysis.** Set the requirements against the current state. The skill has this component include a prioritized remediation plan and a timeline to compliance.

Two subjects recur across the components. Evidence is documented in the inventory, scheduled in the calendar and located and dated under evidence management. Remediation is prioritized in the gap analysis and given deadlines in the calendar.